Code that reacts to declined Claude API requests benefits from knowing what kind of refusal it is dealing with, because handling guidance is given per kind. Claude Platform supplies that classification as the refusal category. Anthropic documents what falls under each category value and what to do about it, and both pieces of information are collected in the reference called "Refusal categories," part of the material on refusals and fallback.